The conference poster is finished except for one headline, and Tomás, the event coordinator, is nervous about letting an AI assistant touch it. He does not want a change saved to the design before he has seen it.

The edit skill in the Canva plugin for Claude addresses that worry. It changes existing Canva designs using what the plugin's listing calls a safe transaction-based protocol. According to the listing, all edits go through a preview-and-approve flow before being committed, so the user stays in control. Tomás could ask, in the words of one of the listing's examples, "Edit the headline text in my Canva design". He would then see a preview, and the change would be committed after his approval. The plugin requires connecting to the Canva MCP server.